**`project_ids[]` and `chats_count` exclude sessions started by project sessions**

The `project_ids[]` filter on the Claude Compliance API endpoint `GET /v1/compliance/apps/sessions/remote` selects sessions of Claude Enterprise projects in the new projects experience. It does not return sessions that one of the project's sessions starts for a user, with the exception of threads on a user's machine. The project's `chats_count` field leaves those same sessions out of its count.